Writing display code for PDFs, images or generated pages is unnecessary when building a runner for a hill-climbing eval of a Claude-powered app. The runner supplies data: it lists input files on the case's results row, lists output files on the trace turn that made them, and leaves fenced markup in replies as it is. Drawing is handled in the Transcripts tab of the full report viewer in `/claude-api hillclimb`, whose prebuilt slots take that data. This applies to the full viewer only, since the lite report just links trace files.